An IT administrator at a university wants a back-end job that talks to Zoom from a server. He writes mostly in Python and is looking for official examples of the server-side authorization.

Zoom publishes three samples for Server-to-Server OAuth, abbreviated S2S OAuth. `server-to-server-oauth-starter-api` is a starter API, `server-to-server-oauth-token` is a utility for generating S2S tokens, and `server-to-server-python-sample` is a Python S2S OAuth sample. Given his language, the last is the natural first stop: https://github.com/zoom/server-to-server-python-sample. If he only needs to produce a token, the utility repository is the one built for that.

The Zoom plugin for Claude, in Anthropic's `knowledge-work-plugins` repository, groups these three under REST API in `community-repos.md`, its curated list of official Zoom sample repositories.